Months ago, Benedikt tried an experimental way of signing in to his team's MCP servers, and his setup notes still list a special environment variable and subcommand. After updating Claude Code, those steps no longer apply, and he needs to know how to connect.

Claude Code 2.1.352 removed the experimental `CLAUDE_CODE_ENABLE_XAA` sign-in for MCP servers. The removal covered all of its pieces: the `claude mcp xaa` command, the `--xaa` flag, and `oauth.xaa` and `xaaIdp`.

Servers that relied on it now use normal OAuth sign-in, which is done from the MCP menu inside a session:

```
/mcp
```

Benedikt should drop the XAA items from his notes and sign in to those servers through `/mcp` with ordinary OAuth.